**Q: I have 30 inspection reports to check against one long fire safety manual, one Claude API request per report. The manual is in the system prompt with `cache_control`. I assumed the cache fills the instant I send the first request. Is that right?**

It fills later than that. If the cache is empty, the API processes the entire first prompt, and it writes the prefix (everything from the start of the request through the marked block) to the prompt cache as Claude starts replying. That moment is the earliest at which your other 29 requests can read the manual from the cache. Sending the first request isn't enough, so watch for the start of its reply before you count on cache reads.